Why would a request miss the prompt cache when its messages are unchanged and only the thinking mode was reverted? On Claude Sonnet 4.6 and Claude Opus 4.6 in the Claude API, leaving adaptive thinking and bringing back a fixed budget produces exactly that miss on the following request. The cached prompt covers the thinking settings too, so swapping `{"type": "adaptive"}` for a deprecated extended thinking configuration with `budget_tokens` counts as a change to it.